A round directory such as `v1/` in `.claude/hillclimb/<flow>/` contains everything `baseline/` has, plus two files about the edit made to the Claude-powered app in that hill-climbing round. `change.md` comes from the analyzer, the step that proposes changes, and explains what changed and why. `change.patch` is the actual diff applied to the codebase.

```
v1/
  change.md
  change.patch
  results.jsonl  summary.json  traces/<id>_rep<k>.json
```